**No automatic plugin updates on an SSH host or in WSL**

Plugins on an SSH host or in WSL may stay at their version even though Claude Desktop on third-party (3P) is recent enough for automatic updates there, which means 20.3155.0 and up, or 19.39161.0 and up with the Enterprise Admin Console. A restriction in the organization's configuration can be the reason, because the app leaves these updates off when certain restrictions apply. Those include `isLocalDevMcpEnabled` set to `false`, `allowedPluginMcpServers`, `allowedWorkspaceFolders` and `blockReadsOutsideWorkingDirectories`.